A modeller's prediction job runs out of GPU memory on a large complex, and he also wants to know whether speeding a tool up changes its numbers.

Each kit in Anthropic's `uplifting-biomolecular-modeling` release of accelerated builds runs its tool in a named mode. `off` is the unmodified tool. `exact` gives the same outputs, faster. `fast` is faster still, with small documented numeric differences. `big` uses the least GPU memory, for inputs the other modes cannot hold, so it fits his oversized complex if his kit offers it. Not every kit has all four modes, and with no mode named, most kits run `fast`.

For a Binder Gauntlet run, the guide says to use the same mode for the controls and the candidates, and to record it in `TOOLS.md`, the file describing how each tool is called.